**Running sessions fall back when a grant credential disappears**

Sessions already running in self-hosted Claude Managed Agents call an MCP server with a different credential, or with none, if the credential for their grant is removed. Archiving has the same effect as deleting, and removing the whole vault does too. To cut off an agent, start by taking the MCP server's entries and toolsets off it, and keep both the vault and its `wag` credential, the type used by workload authorization grants (beta).